# Troubleshooting: a Python Agent SDK todo display stays empty or never updates

These entries apply to an application that uses `claude_agent_sdk` to mirror Claude's todo list from `TaskCreate` and `TaskUpdate` tool calls.

**No task calls appear in the stream.** The session probably lacks the task-tracking tools. From Claude Code v2.1.268, they are on by default only for Claude Opus 4.7, Claude Sonnet 4.6, Claude Haiku 4.5 and earlier models. On other models, including IDs Claude Code doesn't recognize, opt in through the options passed to `query()`:

```python
ClaudeAgentOptions(
    max_turns=20,
    permission_mode="acceptEdits",
    env={"CLAUDE_CODE_ENABLE_TODO_TOOLS": "1"},
)
```

If `CLAUDE_CODE_ENABLE_TASKS=0` is set, Claude Code provides `TodoWrite` instead of the four Task tools.

**`TaskCreate` calls appear, but no task has an ID.** The create input never includes the assigned ID. Save the call's `subject` and `activeForm` in a `pending_creates` dict under the `ToolUseBlock`'s `block.id`. When a `ToolResultBlock` arrives, retrieve the entry with `pending_creates.pop(block.tool_use_id, None)` and take the ID from the user message's `tool_use_result`.

**The result handler crashes.** Three kinds of result should be passed over: one with no pending create, one where `block.is_error` is true, and one without a task ID. This guard covers missing output:

```python
task = (tool_use_result or {}).get("task") or {}
if not task.get("id"):
    return
```

A result that clears all three checks becomes a task with status `"pending"`.

**Tasks are listed, but their status is frozen.** Check how the `TaskUpdate` handler finds the ID. Reading one key is narrower than trying all three names in order:

```python
task_id = block.input.get("taskId") or block.input.get("id") or block.input.get("task_id")
```

When the expression comes back empty, ignore that call.